**Q: Any quick tricks for getting a closer first draft out of Claude Cowork, and for reviewing it faster?**

Two practices help. First, give it an example to match: drop a piece you like into the working folder, and Claude matches its structure and voice. Second, ask it to flag uncertainty by adding this to your prompt:

```
flag anything you're not confident about
```

The flags tell you where to look first when you review the draft. Both practices belong to the "Write in my voice" workflow, in which you build a profile of your writing and save it as the custom skill `/my-voice`.